**"Error: invalid region" from a zoom call**

The message "Error: invalid region (need x1 < x2 and y1 < y2, within the image)" reaches Claude as an ordinary text block in a tool result, not as a Python exception. It appears when a requested rectangle is empty or inverted once its edges have been limited to the viewed image, using expressions such as the one below, where `view_w` is the viewed width. A region that merely overhangs the border is trimmed and processed. This behavior comes from `handle_zoom()` in the Claude Cookbook's Python zoom tool.

```python
max(0, min(x1, view_w))
```